Someone who wants a paid version of Claude chat for personal, individual use is looking for the Claude Pro plan, provided they are in one of the locations where it is supported. A person choosing on behalf of an organization, with a whole team expected to use Claude, should look at the Team and Enterprise plans instead, since Pro is aimed at individual consumers.